A shell script often has to feed a file into a Claude API request and then keep only part of the reply. The Anthropic CLI (`ant`) has a built-in feature for each step. Writing `@path` in a structured flag value or in a stdin body substitutes the contents of that file. Picking fields out of the response needs no `jq` stage, since the `--transform` flag does the extraction when given a GJSON path.